A veterinary clinic helped trial an appointment-notes assistant months ago and chose a $30 monthly limit back then. The assistant has since launched, and the clinic wants to use it far more. The developer is about to suggest disconnecting and starting over.

That isn't needed. The assistant is a Linked billing app, part of Claude Platform OAuth (beta), which bills Claude API requests to organizations that customers link. During testing, anyone linking had to set a spend cap, the most the app can bill them each month, of $50 USD or less. Going live doesn't clear a cap saved in that period, so the clinic's $30 still applies.

What changes at launch is the customer's freedom. With the app live, the clinic can raise the cap, with no practical maximum, or remove it in the Claude Console. The developer's message should simply ask the clinic to update its cap.